A freelance developer, Amara, has her own plugin in a working folder and a zipped plugin that a client emailed to her. She wants to try the two together in one Claude Code session, without installing either of them.

The `--plugin-dir <path>` flag of the `claude` command fits. It loads a plugin for that session only, and the path can point to a plugin directory or to a `.zip` archive, so she does not have to unpack the client's file. The path can also point to a folder of plugins, which loads several at once. Each use of the flag accepts exactly one path. To load two separate locations, Amara repeats it:

```bash
claude --plugin-dir ./my-plugin --plugin-dir ./other.zip
```